A checkpoint in the Access Transparency transparency log (beta, Compliance API) is a signed text that commits to every entry so far, and Anthropic publishes a new one whenever the log grows. After verifying one, store it somewhere durable. The stored copy lets a later run show that the log has stayed consistent since you began watching, rather than merely on the day of the run. Schedule verification no less often than once a day; every hour is also reasonable.